Twelve tools give Claude access to live crypto market data in one claude.com marketplace entry. Four have names starting with `get-coin-`: `get-coin-history`, `get-coin-info`, `get-coin-market-chart` and `get-coin-markets`. Five more also start with `get-`: `get-categories`, `get-crypto-news`, `get-global-market`, `get-top-gainers-losers` and `get-trending`. The set is completed by `compare-coins`, `search-coingecko` and `send_feedback`. Together they make up the tool list of the CoinGecko connector.